**The `amount` field in TRES Finance balance data**

The `amount` field in TRES Finance balance data comes back as a string, not a number. It sits under `balances` in the `internalAccount` GraphQL query:

```graphql
query {
  internalAccount {
    results {
      balances {
        amount
      }
    }
  }
}
```

Because of its type, the tres-asset-balance-validation skill in the TRES Finance plugin for Claude Code tells Claude to always cast it with `float()` before doing any arithmetic on it.